# Design note: version ranges and release tags for Claude Code plugin dependencies

Authors of Claude Code plugins can declare that their plugin depends on another one, pinned to a version range. If a dependency can't be satisfied, the plugin may be refused at install, where the refusal is the install's error message, or it may install and remain disabled, with the problem listed on the `/plugin` **Errors** tab at load time. Three error messages point to choices an author makes.

**Ranges must be valid semver and simple enough to combine.** The messages `has an invalid version requirement` and `... has version requirements too complex to intersect` appear when a range isn't valid semver or when the combined ranges can't be intersected. The fix is to repair the bad range or to simplify a long `||` chain.

**Ranges from several plugins have to overlap.** More than one plugin can pin the same dependency. When no version satisfies all of their ranges, Claude Code reports `<Plugin or Dependency> "<name>" has conflicting version requirements` and lists the ranges involved. A user can respond by uninstalling or updating one of the conflicting plugins, or by asking the upstream author to widen the constraint.

**Releases need tags in the expected form.** The convention is a git tag matching `<name>--v*` in the dependency's repository, so version 1.2.0 of a plugin called `formatter` would be tagged `formatter--v1.2.0`. If no such tag falls in the requested range, the error is `... has no git tag satisfying <range>`. Two responses are available: check that the upstream tags releases with that convention, or relax the range.